**I assumed Claude Code either always prompts for `DISABLE_TELEMETRY` from server-managed settings or never does, based on the variable name. Which is it?**

Neither. For four privacy toggles, Claude Code looks at the delivered value, not the name. The four are `CLAUDE_CODE_DISABLE_NONESSENTIAL_TRAFFIC`, `DISABLE_ERROR_REPORTING`, `DISABLE_TELEMETRY` and `DO_NOT_TRACK`.

If the `env` block in your organization's server-managed settings (the Team or Enterprise configuration fetched from Anthropic's servers) gives one of them a truthy value like `1` or `true`, it is applied with no prompt, since all it can do is switch off tracking, reporting or other nonessential traffic. Give it some other non-empty value, and the security approval dialog appears in sessions where Claude Code asks users for approval.